**An unchanged request whose fetched content changed**

A request to Claude Sonnet 5.6 can look identical to what was sent before and still have invalid thinking blocks, because some content is retrieved by the API. For such content, the prefix check on models with preserved thinking uses the retrieved version, so a change at the remote end can count as a change before the thinking. Two inputs are treated this way: files sent by URL and, on the Claude API, MCP tool lists.